**Q: Does the Claude SDK's refusal fallback middleware ever downgrade a retry from fast mode on its own? I thought it sent one retry per entry and gave up.**

A: It does in one situation. Take a fast mode request and a fallback entry that omits `speed`. The middleware retries at `"fast"`, and if that retry gets a 429 or 529 error, it sends the request once more without `speed`. A model with no fast mode is a different case: the fast retry returns a 400 error. An entry that sets `"fast"` explicitly gets no downgrade and stays fast only. For standard speed from the first retry, set the entry's `speed` to `null`.